**Q: A coworker's Claude Code panel in VS Code looks different from mine. She said it's a setting. I flipped something and nothing happened. What am I missing?**

She is probably using `claudeCode.newLook`, a VS Code setting that Claude Code 2.1.333 (November 30, 2026) added so people can try a new look for the panel.

If you changed that setting and saw no difference, the likely missing step is the reload: the setting applies after a reload, not at the moment you change it. Change `claudeCode.newLook`, reload, and then look at the panel again. The setting was introduced in 2.1.333, so an earlier version does not have it.